**The cap is hit, yet the session asks for input**

Reaching the spend limit does not cancel a question that a thread has already put to your application. In a Claude Managed Agents (beta) multiagent session, you should still respond, and the platform accepts the response because it closes out existing work and starts nothing new. To keep that open request visible, the session favors it over the budget pause: with one thread at `budget_reached` and another waiting for you, the session-level value is `requires_action`.